Mei operates a recipe assistant that sends a whole cookbook with each user question. To judge whether stored text is being reused, she has been eyeballing response times in her logs and guessing, which leaves her unsure.

The Claude API reports this directly. For prompt caching, which a request enables with `"cache_control": {"type": "ephemeral"}` on a content block, the usage stats include `cache_read_input_tokens`: the number of tokens read from the cache. That is the field to check for a cache hit, meaning a call served from an existing cache entry. With the Python SDK, given a `response` from `client.messages.create(...)`:

```python
print(f"Cache read tokens: {getattr(response.usage, 'cache_read_input_tokens', 0)}")
```

She should look at the second and later calls, since the first only creates the entry. In the Claude Cookbook tutorial (August 14, 2024, `claude-sonnet-4-5`), the cache hit showed 187,347 cache read tokens.